The ratings and written comments that members give on a Smart Report are not part of the Compliance API's feedback event. What GET `/v1/compliance/activities` returns is the fact that a particular report was rated, with `report_id` pointing to it. Share recipients, organization admins and the report's delegate (the member who ran it under limited-scope permission) all generate this event, whose type is `claude_insights_report_feedback_submitted`.